Running an agent session in the riv2025-long-horizon-coding-agent-demo (archived, from AWS re:Invent 2025) means wrapping the Claude Agent SDK, loading `BUILD_PLAN.md` with system prompts and example tests, and handling the conversation loop, screenshots and git operations. That job falls to the session manager, `claude_code.py`. It is started as a subprocess by another script, which first clones the repo, reads `PROJECT_NAME`, finds the build plan path and prepares the environment, whether in issue-driven GitHub mode or legacy mode. That parent script, the project's main orchestrator, is `bedrock_entrypoint.py`.